**Claude Code sometimes changes models by itself. Does it respect our `availableModels` allowlist when it does that?**

In most cases it avoids excluded models. Three of the automatic changes work like this:

* **Fallback model chains**: any entry outside the allowlist is dropped from the chain.
* **Plan-mode upgrades**: if the upgrade would land on an excluded model, Claude Code uses an allowed version or stays on the session's model.
* **Automatic model fallback**: the session moves only to an allowed model or to your Default model.

Not every automatic choice is bound this way. Availability fallback on Amazon Bedrock, Google Cloud's Agent Platform, and Microsoft Foundry can go outside a prefix-matched list unless `enforceAvailableModels` is also set in managed settings.